A furniture retailer uses agents on a self-hosted Managed Agents server to answer delivery questions. After overnight maintenance, the page for session risk reviews says "Last check didn't finish".

For risk detection, the first response to that message or to "Failed" is to click **Run check** or wait for the next check. A server shutdown while a check runs makes it fail, so the maintenance may be the whole explanation.

A repeat failure calls for the server log. Search it for `call failed`; the `status` on that line is your inference provider's answer. Then confirm two things:

- The server's inference credential can call `claude-haiku-5-5`.
- The provider's requirements for risk detection are met.

On Kubernetes, the retailer's engineer gets the log with:

```
kubectl -n cma-server logs -l anthropic.com/role=server --tail=-1 --prefix
```